# Who decides what for an MCP extension

SEP-3392 (Extension Lifecycle), a Final Process SEP for the Model Context Protocol (MCP) created on 2026-09-25, divides control of an extension among three roles.

**Extension Maintainers** run the extension day to day. An Extension Maintainer is a maintainer of the extension's repository whose name appears in that repository's `MAINTAINERS.md`. The Core Maintainers appoint them, and the people chosen are normally the leads of the associated Working Group or the facilitators of the associated Interest Group. Every extension MUST have at least one.

The phrase "Extension Maintainer approval" has a narrow meaning: a pull request that at least one Extension Maintainer other than its author has approved. An author's own approval therefore does not count. Extension Maintainers SHOULD also coordinate changes through the Working Group or Interest Group, using that group's decision-making process.

**Core Maintainers** approve exactly one kind of change to an extension repository, the stage change. A stage (Experimental, Beta or Stable) is shown by the directory that holds the specification, so changing stage means moving the specification to another stage directory or to `specification/archived/`. An Extension Maintainer opens the pull request and links the SEP that the change requires, if there is one, and a Core Maintainer approves it. Afterwards the Extension Maintainers repair the links that the move broke, since GitHub does not redirect a moved path.

That narrow review duty does not shrink the Core Maintainers' power. They keep the authority that SEP-2133 gave them over every extension, which includes modifying, deprecating, archiving or removing it.

**Lead Maintainers** sit above that layer and retain a veto over each Core Maintainer decision in SEP-3392.